**Q: I invited a client to my Claude artifact yesterday and she says no email arrived. How can I tell if she even has a Claude account?**

You'll have to ask her, because Claude doesn't reveal to the inviter whether an address has an account. With email invitations (in beta on Pro, Max, Ultra, Team, and Enterprise plans), the invited person can't open the artifact until they have a Claude account under the same address you invited.

If the email never came because she had no account yet, fix it in this order:

1. Have her create a Claude account with that address.
2. Remove the invitation in the artifact's Share menu.
3. Invite her again.